**Timeline: how agentic work spread from engineering to the rest of Canto**

This sequence follows CEO Wain Kellum's account in Anthropic's "Voice of the CEO" customer story on Canto, a digital asset management software company.

**August 2022.** Kellum joins Canto. Since then he has moved it toward an agentic operating model.

**Engineering adopts first.** Looking across the global engineering team, Kellum sees a real disparity in how engineers use the tools and in what they produce. In some cases early adopters reach 3X the output, and Canto wants that result for every engineer.

**Productivity gets a measure.** Engineering leaders develop and roll out an impact score metric. Managers use it to train and coach each team on the best way to use skills and agents.

**The old process becomes a brake.** As 3X productivity spreads, a product development lifecycle that had been very good starts to get in the way, and many of its steps have turned into bureaucracy. Canto can either slow engineering down or speed up everything else.

**A new lifecycle.** Canto develops an AI-driven product development lifecycle. Kellum says the company found that speed does not have to be traded for quality, provided the workflows are redesigned and AI tools do much more of the work. Job responsibilities and the partnership between Product and Engineering had to be rethought.

**Every function follows.** Once engineering has evolved, each function is pushed to reimagine its work the same way. Because Kellum regards this as primarily a people transformation, the Chief People Officer takes on the role of Chief Transformation Officer, accountable for working with functional leaders to align people, process and technology.

**At the time of the story.** Canto's own agents on Claude perform go-to-market functions, handle half of the support tickets, commit code, and close out manual finance work.